Amara has just taken over administration of her logistics company's Claude organization, and her predecessor left no notes. Before she changes anything, she wants to see which roles have been set up.

The Claude API has an endpoint for this in its beta organization API, called List RBAC Roles. It is a GET request that lists the RBAC Roles in the organization:

```
GET /v1/organizations/rbac_roles
```

The path carries no role ID, which suits Amara, since she doesn't yet know any of them. It is the broad view of the organization's roles. A separate endpoint, Get RBAC Role at `GET /v1/organizations/rbac_roles/{rbac_role_id}`, is the one that takes an ID and retrieves a single role.